**I drafted an eval for my skill. How do I get Claude's feedback without it taking over?**

Paste your eval (your attributes of a good output, each with a passing line) into a chat and ask for suggestions only. Claude Academy's AI Fluency for Scientists (beta) course uses this prompt:

```text
Here is an eval I wrote for my [name of your skill] skill:

[your eval]

How would you improve it? Point out any line that two people could grade differently, and anything important I left out. Suggest changes, but don't rewrite it for me.
```

Read the reply, decide which suggestions to take, and edit the eval yourself. Claude's suggestions are advice, and you decide what counts as good.